# Code review: a test client for the cma-dispatcher work-item route

`cma-dispatcher` (anthropics/anthropic-cli) hands each CMA session's work item to that session's sandbox pod when the pod's `fetch` container asks for it over HTTPS. The pseudocode under review imitates that container.

```text
response = POST /work-item/
if status is 404: give up
if status is 410: sleep and retry
if connection dropped: give up, the item is lost
```

**Line 1.** The dispatcher's routes are exact-path and exact-method, so the request has to be `GET /work-item`. It must also carry the credential of the mode in use, a bearer token on the claim path or the `X-CMA-Assignment-Nonce` header on the direct path; the unauthenticated route is `GET /healthz`, which answers 200. The dispatcher picks the item from the pod UID it resolves and from nothing else.

**Lines 2 and 3.** These are swapped. A 404 means no item is assigned to the pod yet, so retry. A 410 means the pod's item is closed, so stop. Waiting would not help, because a pod that has collected one item is never given a second; new work is left for the pod that follows the sandbox's suspend.

**Line 4.** Retrying is safe. An item is collected only once the response has been written to the connection, and a failed write keeps it. The same pod receives the same item on each call until its worker exits or the pod is gone.

```text
response = GET /work-item
if status is 404 or connection dropped: retry
if status is 410: stop
read session_id, work_id, secret, base_url, environment_id
```

The `secret` field is the work queue's secret payload, passed through verbatim.